**Worked example: a multi-week literature agent on the Claude API**

A team builds an agent that reviews research files over several weeks. It has many tools, and each file read returns a large result that can be requested again. The team matches each trait to a feature.

**Trait 1: sessions span weeks.** The memory tool, which stores the agent's notes outside the context window, is the first thing to try. The team plans to track tool-call overhead and to look for stale memory when a recorded fact later changes.

**Trait 2: large, re-fetchable results.** Tool-result clearing, which drops old tool output, comes first here. The risk is the agent re-reading what was just cleared, and the settings to adjust are `keep` and `trigger`.

**Trait 3: many tools.** Their definitions take up context, so the team adds tool search to trim tool-definition bloat.

**Testing.** The team sets up a harness modeled on `run_research_session`, the Python agent loop in the Claude Cookbook's context engineering notebook, which returns `token_trajectory`, `events` and `tool_counts`. With `baseline` and `combo_run` as two results from that loop, the tool counts expose both risks:

```python
reads = combo_run.tool_counts.get("read_file", 0)
baseline_reads = baseline.tool_counts.get("read_file", 0)
n_memory_calls = combo_run.tool_counts.get("memory", 0)
```

More reads than the baseline points to re-reading, and the memory count indicates call overhead. The team runs a handful of configs, plots their token trajectories side by side, and compares task quality, latency and token spend before settling on values.